An engineer is moving abroad and plans to rent out his house in Zaragoza. He worries that a tenant might stop paying or damage the kitchen, and he wants a rough idea of what protection would cost each year.

With the ARAG Spain connector for Claude, he can raise these worries in his own words. Users can ask naturally about unpaid rent, legal disputes, tenant-caused damage or other concerns related to renting out a home. The connector can explain the available protection and ask the minimum questions needed to check initial suitability. It can also let him review his answers and then request an indicative annual price.

That price is based on the rental and property details he provides. It is indicative only, and the connector does not confirm insurance acceptance.